A code-review bot written in Go ships as one binary, and its author would rather add no token file or companion process. SPIRE Agent already runs on the host.

The Anthropic Go SDK accepts a token provider, a function it calls before each Workload Identity Federation exchange. With go-spiffe v2, that function fetches a JWT-SVID (the workload's signed identity token) from the SPIFFE Workload API:

```go
// imports: "context", "os",
// "github.com/anthropics/anthropic-sdk-go/v2" and its "option" package,
// "github.com/spiffe/go-spiffe/v2/svid/jwtsvid",
// "github.com/spiffe/go-spiffe/v2/workloadapi"
const audience = "https://api.anthropic.com"

ctx := context.Background()
source, err := workloadapi.NewJWTSource(ctx)
if err != nil {
	panic(err)
}
defer source.Close()

fetchJWTSVID := func(ctx context.Context) (string, error) {
	svid, err := source.FetchJWTSVID(ctx, jwtsvid.Params{Audience: audience})
	if err != nil {
		return "", err
	}
	return svid.Marshal(), nil
}

client := anthropic.NewClient(
	option.WithFederationTokenProvider(fetchJWTSVID, option.FederationOptions{
		FederationRuleID: os.Getenv("ANTHROPIC_FEDERATION_RULE_ID"),
		OrganizationID:   os.Getenv("ANTHROPIC_ORGANIZATION_ID"),
		ServiceAccountID: os.Getenv("ANTHROPIC_SERVICE_ACCOUNT_ID"),
		WorkspaceID:      os.Getenv("ANTHROPIC_WORKSPACE_ID"),
	}),
)
```

The provider has the signature `func(ctx context.Context) (string, error)` and returns `svid.Marshal()`. Its audience must equal the federation rule's `audience`. This arrangement makes spiffe-helper unnecessary.